**`resources` in the Archive Session example response**

`resources` is a list on the Managed Agents session returned by Archive Session (Claude API, beta), with entry IDs prefixed `sesrsc_`. The example holds two types. A `file` resource has `file_id` and `mount_path`; a `github_repository` resource has `url`, `mount_path` and `checkout`. This excerpt omits the timestamps:

```json
{
  "id": "sesrsc_011CZkZCKr6eXym1gWMPdQiu",
  "mount_path": "/workspace/example-repo",
  "type": "github_repository",
  "url": "https://github.com/example-org/example-repo",
  "checkout": { "name": "main", "type": "branch" }
}
```